**Q: Our system prompt carries a big reference manual. I'm thinking of pulling it out and letting Claude fetch sections through a tool. Any downside?**

Accuracy can drop. The Claude Cookbook's cost-optimization guide for the Claude API (August 9, 2026) calls this tool wrapping and tested it with a `read_manual` tool on a Sonnet, medium-effort claims agent. Cost fell to about $0.021 per task, roughly matching an explicit cache breakpoint on the system block (about $0.022). The pass rate, however, was 9/10 in both trials, while the breakpoint kept 10/10. Through a tool the model only sees the sections it thinks to fetch. On borderline escalation cases it can therefore decide from a partial reading, or run out of turns while paging through the manual.